**Write access is gone, but the Bundle still lets Claude read the repository**

This happens when the repository had two grants. In claude.ai, a person can give one repository both write and read-only access on a Claude Tag Bundle, and a read through the Claude Tag API (beta, Claude Enterprise organizations only) reports it under write access alone. Dropping the write entry uncovers the read-only one. Ending both grants requires an Update Bundle Repositories request that includes `repositories` and `read_only_repositories`, with the repository absent from each.